Brightdeck, the presentation plugin in the Claude marketplace also known as A.I. Slides by Brightdeck, accepts several kinds of starting material. Its listing says it can generate a full presentation from a topic, an outline or a prompt. A second listed feature covers material that is already written: Brightdeck turns documents, reports and rough notes into a slide deck.